**Q: I'm new to pr-review-crew. We've been running it in the default mode and want it to start requiring reviewers. What do I change in the config, and how do I protect the crew's own files?**

The pull request review crew in anthropics/claude-quickstarts defaults to `mode = "observe"`. To switch, edit `crew.toml` on the default branch, list your `reviewers` as GitHub logins, and set:

```toml
mode = "enforce"
```

Next, list `.github/` and `tools/pr-crew/` in `CODEOWNERS` and turn on "Require review from Code Owners". The first directory holds the workflow and the second holds the installed crew, so a change to either then needs its owners' review. Enforce mode also depends on branch protection settings, such as requiring the check `review-crew / people`.